Contacts, leads, opportunities and templates all appear in the names of the fetch tools that Claude can use with Close CRM. The lead-related names are `fetch_lead`, `fetch_lead_status` and `fetch_lead_smart_view`. Opportunities show up in `fetch_opportunity`, `fetch_opportunity_status` and `fetch_pipeline_and_opportunity_statuses`. The two template tools are `fetch_email_template` and `fetch_sms_template`, and `fetch_contact` completes the set. All nine are listed in the Claude marketplace as tools of the Close MCP server, a Model Context Protocol (MCP) interface to Close.